Refusals or throttling on requests for 128,000 output tokens have a configuration fix in self-hosted Claude Managed Agents. The case to watch is an upgrade from 0.16.0 or earlier where Amazon Bedrock or a model gateway serves `claude-opus-4-7` or `claude-opus-4-6`. If that route turns away or slows such requests, halve the figure for those models by placing this line in their `models.settings`:

```yaml
max_tokens: 64000
```